Claude Fable 5.2, 5.1 and 5, Claude Opus 5.6, 5.5, 5 and 4.8, Claude Sonnet 5.6, 5.5 and 5, and Claude Haiku 5.5 can all run Claude Managed Agents sessions in which the agent continues during tool calls. That holds on the Claude API, Claude Platform on AWS, and Claude Models on Google Cloud (Anthropic managed). Claude Mythos 5.2, 5.1 and 5 are supported as well, though not on Claude Platform on AWS. The beta feature that these models support is async tools.